Every morning, a mindfulness app opens with a short poem that unfolds on screen. Its Java developer knows which call starts a live reply from Claude but isn't sure what object to pass in.

In the Anthropic Java SDK, `client.messages().createStreaming(params)` takes a `MessageCreateParams`, which is assembled with a builder:

```java
MessageCreateParams params = MessageCreateParams.builder()
    .model("claude-opus-5-6")
    .maxTokens(64000L)
    .addUserMessage("Write a haiku")
    .build();

try (StreamResponse<RawMessageStreamEvent> streamResponse = client.messages().createStreaming(params)) {
    streamResponse.stream()
        .flatMap(event -> event.contentBlockDelta().stream())
        .flatMap(deltaEvent -> deltaEvent.delta().text().stream())
        .forEach(textDelta -> System.out.print(textDelta.text()));
}
```

Three settings come before `.build()`. `.model("claude-opus-5-6")` names the model, `.maxTokens(64000L)` sets the token limit as a Java `long`, and `.addUserMessage("Write a haiku")` supplies the prompt. The call returns a `StreamResponse` of `RawMessageStreamEvent` items, opened here in a try-with-resources block, and the app shows each text fragment as it arrives.